Refreshing the tab that shows the locally served viewer for a Claude Managed Agents session is fine, but copying its address into a second tab or browser is not. The link is single-use and has a 2-minute window, counted from when the ant CLI prints it. A fresh link comes from rerunning the command that produced it, `ant beta:sessions connect` with `--web`, in CLI version 1.32.0 or later.